Despite its new major number, `anthropic` 1.x is by design a small step from the last 0.x release of the Claude API's Python SDK. No method was restructured, and no new coding pattern is required. Small does not mean free of removals, though: surface that had long been deprecated is gone in 1.x. The Text Completions API, reached through `completions.create`, is one such removed piece, so code that still depends on it needs editing.